Claude Ship, which Anthropic launched in beta on November 23, 2026 for GitHub repositories, has three parts. The first is Code Review, already generally available at launch. The other two are new agents that were in public beta: PR Steward and Claude Approvals. Between them, the three cover a pull request's flow through review, fix and approve until it is ready to merge.